Kofi, a junior product designer at a bank on a Claude Enterprise plan, is working at claude.ai/design. He adjusts his team's button colors without trouble, but when he tries to make the set available across the company, a note tells him to contact his administrator.

Nothing is broken. In standalone Claude Design, Enterprise plans can reserve publishing a design system, setting the organization default, and deleting a design system for users in custom roles with the Claude Design Admin permission set to "Can manage." Users without that permission can still create, edit, and use any published design system, and they see the note only when they try to publish, set the default, or delete.

Kofi can ask his administrator about the permission, which covers only the standalone app, not design systems created in Artifacts.